The Account Intelligence breakout in Anthropic's agent-sdk-workshop gives its renewal-briefing agent mock data to work with. The data has three parts: account details, recent interaction history, and a sales playbook knowledge base (KB). The interaction history contains notes from quarterly business reviews (QBRs) and support touchpoints. The playbook KB covers churn signals, upsell triggers and competitive displacement.